**Fetching the rest of a role's permissions**

One response may not contain every permission that an RBAC (role-based access control) Role grants. To continue, a Claude Enterprise client takes the opaque cursor from the previous Claude API response and passes it as the `page` query parameter:

```bash
curl "https://api.anthropic.com/v1/organizations/rbac_roles/$RBAC_ROLE_ID/permissions?page=eyJjdXJzb3IiOiAicmJhY19yb2xlXzAxIn0" \
    -H 'anthropic-version: 2026-10-21' \
    -H "Authorization: Bearer $ANTHROPIC_API_KEY"
```

That cursor comes from the `next_page` field, and `"has_more": true` is the signal that another page exists. Both fields belong to List RBAC Role Permissions, an endpoint restricted to Claude Enterprise organizations.